Lucía runs the gateway through which her company's Claude Code traffic passes; developers point to it with a custom `ANTHROPIC_BASE_URL`. After an upgrade she spots a pattern in the logs: her gateway rejects a request with a 400, and then the request arrives a second time. She wonders whether something on the client side is broken.

A change in Claude Code 2.1.304, released October 19, 2026, can explain it. That version turned the tool search feature on by default behind a custom `ANTHROPIC_BASE_URL`. If the gateway answers with a 400 or a 422, Claude Code retries the request without tool search. Developers behind a gateway therefore have nothing to switch on, and a gateway that turns the request down with one of those two status codes receives it again with tool search left out.